After an afternoon of trying different orders on the dependency graph that Claude drew from her syllabus, a history lecturer has settled on a sequence. Retyping the schedule and matching each week to the readings would be the dull part. Claude can write it in the same conversation, using the order she landed on in the graph:

```
Write the revised schedule based on the reorder we landed on. Week by week, with chapter mappings.
```

The result is a week-by-week syllabus with chapter mappings, ready to hand to students. She can also ask Claude for the revised syllabus as a document, a step that comes once the order is settled.